A small agency runs two agent products: one draws charts from client spreadsheets, and the other builds landing pages. The team has been maintaining its own scripts to start containers, install different libraries for each product, and add capacity on busy days.

Environments in Claude Managed Agents cover this work. An environment is a reusable configuration template for spinning up containers in Anthropic's infrastructure. The agency can create one environment for data visualization and another for web development, each with its own package set, and reuse them across many sessions. Every session names the template it needs through `environment_id`, which is required at session creation.

Anthropic handles scaling, container lifecycle, and work orchestration. The agency's remaining job is to describe each kind of container once, by creating an environment with `POST /v1/environments`, and to choose the right one per session.